**We have a quickstart sandbox and a Kubernetes cluster, both self-hosted Claude Managed Agents. Do the email settings live in the same spot on each?**

They don't. If the sandbox uses the quickstart's mock sign-in provider, its settings file is `compose.config.oidc.yaml`, and the `mail` settings and `console.url` go there.

On Kubernetes, nest the same settings under `config` inside the `server` block that you already have. Creating another `server` block is a quiet way to lose configuration: when two blocks share a name, Helm keeps the last one only and shows no error.

In either deployment, the SMTP password stays out of the settings file and goes in the server's environment as `CMA_MAIL__PASSWORD`. Restart the server once the edits are made.